Modernizing TypeScript code from the beta period of Claude's file uploads involves a version check and a header removal. The `files-api-2025-04-14` header belongs to older code and should be dropped, since the Files API has left beta. The SDK package, `@anthropic-ai/sdk`, has to be at 0.119.0 or later. With both in place, file operations are header-free calls on `client.files`:

```typescript
await client.files.delete("file_011CNha8iCJcU1wXNR6q4V8w");
```